Changing nothing but a credential's `display_name` (`displayName` in Java and PHP, `DisplayName` in C# and Go) or `metadata` still counts as a restricted Claude API call inside a `limited` cloud sandbox of Claude Managed Agents (beta). The error is 403. It also applies to creating or updating a vault, to creating an `environment_variable` credential or updating its `auth`, and to the same operations on `mcp_oauth` or `static_bearer` credentials without a `refresh` block. Keys from the session's organization begin to see it at a later date, and other organizations' keys see it in stages from December 14, 2026.